**`ce-plugins-2026-09-01` and the plugins API in Ruby**

`ce-plugins-2026-09-01` was the beta header sent by the beta plugins methods and commands. Anthropic Ruby SDK 2.21.0 (2026-12-14) stopped sending it, because the API no longer needs it, and added support for plugins and plugin marketplaces outside beta. In that release the beta method and CLI command that write a plugin's installation setting were renamed from `set` to `update`, the name they have outside beta.